**Decision guide: which agent memory activity answers your question?**

The Claude Compliance API feed (`GET /v1/compliance/activities`) has several similarly named activity types for agent memory. A memory store is the container, identified by `memory_store_id`, and a memory document is an item that belongs to it, identified by `memory_id`. Pick the type by what you want to know.

**When did this store come into being?** Filter for `platform_memory_store_created`.

**Was the store renamed or its details edited?** Use `platform_memory_store_updated`, which covers updates to a store's name, description or metadata. Like the creation event, it identifies the store by `memory_store_id`.

**Why does the store refuse new writes?** Look for `platform_memory_store_archived` (PlatformMemoryStoreArchived object). Once archived, a store rejects new memory writes and cannot be attached to new sessions. Archiving leaves two operations open: deletion and redaction remain permitted for privacy scrubbing.

**Was the whole store removed?** That is `platform_memory_store_deleted` (PlatformMemoryStoreDeleted object), which carries `memory_store_id` and an optional `workspace_id`. For very large stores, removal of the memory content may complete asynchronously, so the activity alone does not show that all content is already gone.

**Was a single document removed?** Choose `platform_memory_deleted` (PlatformMemoryDeleted object). It names the document in `memory_id` and its store in `memory_store_id`, and it may include `workspace_id`. Its optional `memory_version_id`, for example "memver_01HX...", points to the deletion tombstone and ties the event to the version history.

The two deletion types are easy to confuse. The one with `_store_` in its name concerns the store, and the one without it concerns a document.